**Q: Surely a lesson that half meets a criterion gets a pass or partial credit from the k12-teacher-skills sample judge? And what does the judge send back?**

A half-met criterion fails. The sample LLM-as-judge system prompt in the evals README of anthropics/k12-teacher-skills defines a pass as a criterion that is clearly and fully met, and a fail as one that is absent, incomplete or only partially met. For output, the prompt requires only a valid JSON array, with no preamble, no markdown fences and no trailing text. Each element has this form:

```
{"id": "...", "pass": true|false, "explanation": "one sentence"}
```

The `pass` value is either true or false, which leaves no middle score, and the `explanation` field holds one sentence.